**Q: I like to kick off a long task and walk away. If I close the Claude panel in Google Sheets, it keeps running in the background, doesn't it?**

It doesn't. Claude for Google Workspace, the beta sidebar extension for Google Docs, Sheets, and Slides, does not keep working if you close the sidebar or the browser tab that holds the file. Closing the sidebar stops the current task, so keep it open until Claude finishes.

You don't have to watch it, though. Switching to other browser tabs while Claude works is fine, as long as the file's tab and the sidebar both stay open.